**Combining `availableModels` with `deniedModels`**

`availableModels` is Claude Code's allowlist of selectable models, and `deniedModels` removes specific models from what that allowlist would permit. Together in `managed-settings.json`, the two keys below permit Opus and Sonnet models and block Opus 5.5. The file matters because `deniedModels` is read from managed settings only, and the key requires Claude Code v2.1.283 or later.

```json
{
  "availableModels": ["opus", "sonnet"],
  "deniedModels": ["claude-opus-5-5"]
}
```